A film production coordinator, Sam, needs a call sheet drafted within the hour. Claude won't answer in the Slack channel where the crew is talking, which is shared with an outside equipment rental company. Sam has been mentioning it over and over in the same channel.

The practical fix in Claude Tag, the Claude app that responds to `@Claude` in Slack, is to change location. Sam should move the conversation to an internal channel that belongs to a single workspace, or to a DM, and mention Claude there. This applies to Slack Connect channels (shared with another company) and to channels shared across workspaces in an Enterprise Grid.

For a Slack Connect channel like this one, Sam can also ask an admin to turn Claude on. One exception: a private notice starting "Claude can't work with you in this conversation: it couldn't confirm" should go to the admin instead.